# The response of List Compliance Role Permissions

The Claude Compliance API reference documents an object named `PermissionListResponse` and describes it in five words: "Permission granted by a role." The object belongs to the reference for List Compliance Role Permissions, the endpoint that lists what a given role in an organization grants. Anthropic's example of a 200 response from that endpoint looks like this:

```json
{
  "data": [
    {
      "action": "claude_code",
      "resource_id": "a1b2c3d4-e5f6-4789-a012-3456789abcde",
      "resource_type": "organization"
    }
  ],
  "has_more": true,
  "next_page": "cGFnZV90b2tlbl9leGFtcGxlXzE3MzQ1Njc4OTA="
}
```

The example has an outer layer and an inner layer. On the outside are three fields. The first, `data`, is an array of permission objects. A boolean called `has_more` follows it, and a string called `next_page`, which holds a token, comes last.

Inside `data`, the example contains a single permission entry, and that entry also has three fields: `action`, `resource_id` and `resource_type`. Its `action` is `claude_code`. Its `resource_type` is `organization`, and its `resource_id` is the sample value `a1b2c3d4-e5f6-4789-a012-3456789abcde`.

Because both layers have three fields, they are easy to confuse. The names `data`, `has_more` and `next_page` belong to the top level of the example response, whereas `action`, `resource_id` and `resource_type` belong to a permission entry in the array.